**General content blocks no longer go into a non-beta system message (Claude API SDKs)**

System messages used to take the same general blocks as user and assistant messages. Outside beta, the new C#, Go, and Java majors narrow them to text. Java v3 shows the edit:

```java
// Before
builder.addSystemMessageOfBlockParams(List.of(ContentBlockParam.ofText(textBlock)));

// After
builder.addSystemMessageOfBlocks(List.of(textBlock));
```

Java's content class, accepted by `addSystemMessage`, is `SystemMessageParam.Content`. In C# v13, a `List<ContentBlockParam>` won't convert to `SystemMessageParamContent`, so supply a string or text blocks. Go v2 declares `SystemMessageParam.Content` as a slice. The element type in all three is `TextBlockParam`.